`managedMcpServers` pushes MCP (Model Context Protocol) servers to all users of Claude Desktop on 3P. Each entry sets a transport of `"http"`, `"sse"` or `"stdio"`, connection details, and optionally a `toolPolicy` map that restricts that server's tools. The key is delivered through Desktop's device management policy or the `desktop` block of a Claude apps gateway policy. Gateway delivery requires Claude Code v2.1.232 or later on the gateway server. Claude Code has a setting with the same name that takes different fields.